`settings.enabled`, read from the `anthropic_beta_claude_tag_slack_channel` data source, tells you whether Claude is on in a channel when the data source has this argument:

```hcl
include_inherited = true
```

The argument returns settings as they apply after inheritance instead of the stored values. Check it before a Terraform removal, because the Claude Tag API (beta, Claude Enterprise only) refuses with `slack_channel_enabled` while Claude is on, except under a restricted compliance configuration.